Discharge instructions are what a hospital-software team rewrites into plain language with Claude, and the text contains protected health information (PHI). The team wants to try a Claude model that requires 30-day data retention, and a developer proposes creating one more workspace with that setting.

The path on Claude Platform is different: ask the Anthropic account team about a separate HIPAA-ready organization, and send no PHI until they confirm that it's ready. An extra workspace can be the wrong place for this data, because a company whose Business Associate Agreement (BAA) covers PHI only under zero data retention (ZDR) must not send PHI through a workspace with 30-day retention. While the team waits for confirmation, any trial of the model has to use text without PHI.